**Q: I've got the Zoom Video SDK initialized on Windows. What are the main feature objects I can pull off the root to control what my own app sends?**

Those are the core helpers. The Zoom plugin's Video SDK guide in `anthropics/knowledge-work-plugins` places them at Level 1, directly under the root `IZoomVideoSDK`, and describes them as controlling your own streams. There are ten getters:

- `getVideoHelper()`
- `getAudioHelper()`
- `getShareHelper()`
- `getChatHelper()`
- `getUserHelper()`
- `getRecordingHelper()`
- `getCmdChannel()`
- `getLiveStreamHelper()`
- `getPhoneHelper()`
- `getLiveTranscriptionHelper()`

Each returns a pointer to the matching interface. `getVideoHelper()` gives an `IZoomVideoSDKVideoHelper*`, for instance, and `getCmdChannel()` gives an `IZoomVideoSDKCmdChannel*`.